A handover checklist for a freshly deployed Claude Enterprise MCP tunnel on Kubernetes has two parts. First, a written record: each future change needs the Helm chart's version and digest, so store them beside `values.yaml`. Second, a do-not-delete list of Secrets. It includes `tunnel-connect`, and it includes whichever certificate Secret the values file currently names, either `tunnel-ca` (your certificate authority) or `tunnel-tls` (your server certificate and key), for as long as it is named there.